Shuffling tool order or placing `cache_control` markers is harmless for a Claude Opus 5.5 conversation under preserved thinking, the Claude API rule that a replayed `thinking` block must match what preceded it. Altering the tool set partway through is different: the reasoning after that point is lost or the request fails. The append-only route keeps the tool's entry in `tools` and signals the change separately, with `tool_addition` to add one and `tool_removal` to withdraw one.